**Q:** I keep seeing different error types in the `anthropic` crate's function signatures. How do I know which one to expect, and do I have to handle each separately?

**A:** In Anthropic's Rust SDK (anthropic-sdk-rust), a function returns the narrowest error that it can fail with, without variants that it cannot return. The type follows from what the function does:

- `CallError` if it sends a request
- `StreamError` or `BodyError` if it reads a response
- `ParseJsonError` if it only parses

Separate handling is optional, since all of these convert into `anthropic::Error`, which can serve as the common type.